**Claude Code dropped me to the classic renderer after fullscreen failed to start. What are my options from here?**

There are two commands, depending on what you want. If the classic renderer suits you, run `/tui default`. In this situation it saves the `tui` setting, which is Claude Code's stored renderer choice, and doesn't relaunch the session.

If you'd like another attempt at fullscreen rendering, the research preview mode, run `/tui fullscreen`. Should that session fail to finish starting as well, report the problem. You can use `/feedback` inside Claude Code or open an issue at https://github.com/anthropics/claude-code/issues, and you should include the name and version of your terminal emulator.